Priya runs platform operations for a small logistics company, and every new hire means someone clicking through settings to give them access to the right team area. She wants that access written in files that her team can review. The Anthropic Terraform provider (`anthropics/anthropic`), which manages an Anthropic organization as code and is public beta software, has a resource for this: `anthropic_workspace_member`. It represents one user's membership in a Workspace and requires three string arguments. `user_id` names the User, `workspace_id` names the Workspace, and `workspace_role` sets the role.

```terraform
resource "anthropic_workspace_member" "example_workspace_member" {
  workspace_id   = anthropic_workspace.example_workspace.id
  user_id        = "user_01WxYzAbCdEfGhJkMnPqRsTu"
  workspace_role = "workspace_admin"
}
```

None of the three arguments may be omitted. Because the provider is in beta, Anthropic warns that breaking changes may require updates to her configuration.